Upserting on the email address, meaning a single database operation that inserts an account or updates the one with a matching address, is ruled out in Sign in with Claude, which is in beta. Don't let an authentication library link accounts by email address either, unless it follows every rule of Step 5, the step that creates or links the user's account. Those rules include looking up by the ID token's `sub` first, comparing addresses exactly after lowercasing only A to Z, and checking the `email_verified` claim.